**Q: `anthropic_beta_memories` in Terraform: which optional arguments, and where's the output?**

Besides the required `memory_store_id`, this data source in the Anthropic Terraform provider accepts five optional arguments:

- `betas`, extra values for the `anthropic-beta` header
- `depth`, how far below the path prefix to list
- `max_items`, the maximum number of items to fetch
- `path_prefix`, which limits results to memories whose path starts with it
- `view`, which decides whether each memory includes its `content`

Results come back in `items`, a read-only attribute list. Each entry in it carries nested attributes such as `id`, `path` and `type`.